**Decision Guide: What to Ask the S&P Global Plugin for Claude**

The S&P Global plugin in the Claude Marketplace offers financial data and analytics skills for company tear sheets, industry transaction summaries and earnings call previews, and its listing says more skills are coming soon. The kind of document you need points to the kind of request to make.

**If you need a profile of one company,** ask for a tear sheet. The tear-sheet skill produces professional company tear sheets using S&P Capital IQ data via the Kensho LLM-ready API MCP server, and its description covers requests for a tear sheet, a company one-pager or a company profile. The listing's sample prompt is "Make a corporate development tear sheet on BNY Mellon", which returns a cleanly formatted document containing financials, peer comps (comparisons with peer companies), fit analysis and integration considerations.

**If you need to see recent deals across a sector,** ask for an industry deal flow digest. The listing suggests "What deals closed in AI/ML this month?" The answer arrives as a single-slide .pptx with key takeaways on the sector's recent funding round activity.

**If a company is about to report earnings,** ask for a preview before the release. With the prompt "Prep me for Salesforce's Q3 earnings", the listing describes a research report on recent performance, the competitor landscape, consensus estimates and key themes to watch.

The listing describes all three example outputs as sourced from S&P Capital IQ.